**I want to join Claude Code usage to our staff directory. What identifier does the Claude Code Analytics API hand me for each person?**

An email address, found in the record's `actor` object, which says who performed the Claude Code actions. For a user it looks like this:

```json
"actor": {
  "type": "user_actor",
  "email_address": "developer@example.com"
}
```

That is the form for users who authenticate through OAuth, and it is the most common one. Not every record will join on email, though. Activity performed with an API key shows up as an `api_actor`, identified by `api_key_name`. Check which kind of actor you have first: match `user_actor` records to your directory by `email_address`, and group `api_actor` records by key name.